Producing nothing is worse than producing a partial report, because the absence goes unnoticed until the meeting, and a run that stops to wait for an answer produces nothing. That argument, from the Claude for Manufacturing scheduling document, explains the plugin's no-questions rule for its unattended morning report. At the points where a run with a person present would ask about the date range or about choosing among several exports, it reads the production-day range from `## Plant context` and states what it used.